Strange containers have appeared in the cluster of a crop-planning startup, and no one on the team deployed them. The same cluster carries the connection that lets Claude query the company's soil-sensor servers.

That connection is a research preview MCP tunnel in Claude Enterprise, and its page in claude.ai shows a **Beta token**. The same response holds when the page says "Use connect tokens for this tunnel." Because a cluster could be exposed, an Owner begins on the **Tunnels** page and revokes each active Tunnels API key with **Manage keys** under **Tunnels API**.

Next comes the procedure for responding to a compromised MCP tunnel, which applies whenever a cluster, a host, or an Owner's account could be exposed. That procedure already includes the check of each tunnel. If a tunnel on a release before 3.0.0 has to be checked, the team asks its Anthropic account team and revokes no certificate until then.